**Why an exact string match on the interruption notice can fail**

Code that compares a response's last `thinking` block with `This part of the response was interrupted before it finished.` matches exactly under `display: "updates"` and `display: "summarized"`. Under `"titles"` a newline trails the sentence, and under `"omitted"` there is no text to compare. The block is the progress update (Claude API beta) that models like Claude Fable 5.1 can leave for unfinished work after an early stop, when Resumable Messages is off.